**A memory write that succeeds but still returns an error**

Claude Code does not block a write that makes the auto memory index too large to load in full. The new content is saved, and Claude is then told that the tail of the index can no longer be seen by readers and that the file should be rewritten to fewer than 140 lines. For a 214-line file measured against the 200-line limit (the other limit is 25KB), the error about `MEMORY.md` begins:

```text
Error: this write left the memory index at MEMORY.md at 214 lines, over its 200-line read limit
```